Two conditions mark the summary from which a Claude API message thread may be restarted when async tools are involved: the summary exists, and no tool call is running at it. If threshold compaction (beta header `compact-2026-01-12`) fires while a call is in progress, the second condition fails, so skip the create request. Until a qualifying block arrives, each request carries the prior messages, the `compaction` block placed after them, and the `compact_20260112` edit, and omits `thread`.